# Code review: pre-registering an internal plugin marketplace for Claude Code

An admin wants developers to receive the company's plugin marketplace with no manual setup. The marketplace repository is on GitHub Enterprise Server (GHES), a self-hosted GitHub instance that Claude Code supports on Team and Enterprise plans. The proposed change to managed settings, Claude Code's organization-wide policy configuration, is:

```json
{
  "extraKnownMarketplaces": {
    "internal-tools": {
      "source": {
        "source": "git",
        "url": "git@github.example.com:platform/claude-plugins.git"
      }
    }
  }
}
```

**Keep: the setting and the full URL.** `extraKnownMarketplaces` is the right place to pre-register a marketplace. Writing `platform/claude-plugins` alone would have been a mistake, because the `owner/repo` shorthand resolves to github.com.

**Change: the protocol.** SSH clones fail on any machine that does not yet trust the GHES host key. Claude Code runs git non-interactively and refuses SSH hosts that are missing from `known_hosts`. HTTPS is preferred, and HTTPS with a git credential helper does not depend on `known_hosts`. The revised entry is:

```json
{
  "extraKnownMarketplaces": {
    "internal-tools": {
      "source": {
        "source": "git",
        "url": "https://github.example.com/platform/claude-plugins.git"
      }
    }
  }
}
```

**Add to the rollout message: credentials remain per machine.** The entry registers the marketplace under the name `internal-tools`, but the clone itself uses whatever git credentials each machine already has. A developer whose machine has none will not be asked for them. The clone fails, and the reason appears on the **Errors** tab of `/plugin`, so the message should send developers there first.